Priya has just taken over a logistics company's automation project. Her predecessor kept a spreadsheet of the agents the team had built on AWS, and nobody trusts it anymore. She wants the real inventory straight from the service.

For Claude Managed Agents on Amazon Bedrock, which is in beta, the List Agents endpoint gives her that inventory. It is a `GET` request to the path `/anthropic/v1/agents`, sent to a Bedrock host that contains the AWS region:

```
GET https://bedrock.$AWS_REGION.amazonaws.com/anthropic/v1/agents
```

Priya replaces `$AWS_REGION` with her team's region and signs the call with AWS SigV4, the AWS request-signing scheme. The response holds a `data` array with one item per agent, including its `id`, `name` and current `version`. By default a page has at most 20 results and archived agents are left out, so a complete inventory needs the `page` and `include_archived` query parameters too.